**`claude doctor`**

`claude doctor` is a Claude Code command that prints a diagnostic report. Run it from your normal shell, not from inside a Claude session:

```bash
claude doctor
```

The report it produces can be attached to a support ticket. It is the suggested next step when you are still stuck on a Claude Code installation or authentication problem after trying the usual fixes.